**Q: Which parts of the S&P Global Corp Dev tear sheet are off-limits when trimming for length?**

Three parts are on the "Never cut" list in the Corporate Development (Corp Dev) template of the S&P Global plugin's tear-sheet skill: Business & Product Overview (section 2), the core table of the Financial Summary (section 5) and Integration Considerations (section 8). The template, found in the anthropics/financial-services repository, targets 2 pages and takes its cuts elsewhere, starting with the Ownership Snapshot. Note that for the Financial Summary the protection names the core table. The interpretive prose below the Capital Structure sub-table does appear in the cut order.